Before recommending a new plugin release to his department, Omar, a tools owner at a Claude Enterprise travel company, wants to know whether its contents were checked and what the check found. The response of Get Plugin Version in the Claude Plugins API is the place to look. A sample response from `GET /v1/organizations/plugins/{plugin_id}/versions/{version}` includes a `content_scan` object with three fields:

```json
{
  "content_scan": {
    "assessment": "warn",
    "reason": "credential_exposure",
    "status": "completed"
  }
}
```

In this sample, `status` is `completed`, `assessment` is `warn` and `reason` is `credential_exposure`. Omar requests the release with `latest` as the `version` path parameter and reads those three fields before he makes his recommendation. The Plugins API is not available to Claude Platform (Claude Console) organizations or to organizations with HIPAA readiness enabled.